A consultant who has spent years advising retailers takes on his first pharmaceutical client. The executives are eager about AI yet say they aren't ready, and he can't see why they hesitate more than his earlier clients did.

Anthropic's Enterprise AI Transformation Guide for Life Sciences calls this gap between appetite and readiness "no surprise." Part of its explanation is the stakes, which it says are higher in life sciences than almost anywhere else, because patient safety and scientific integrity depend on getting it right.

The gap itself comes from Deloitte's 2026 State of AI in the Life Sciences and Healthcare Industry report: 72 percent of companies planned to deploy agentic AI in the next two years, but only 34 percent felt highly prepared. Stakes are one cause among several in Anthropic's account, which also cites fragmented data, compliance frameworks, and scientists' questions about rigor.